`InputRequests` is a map type in the Model Context Protocol (MCP) 2026-07-28 schema. It holds requests that the server initiates and the client must fulfill. Each key is an identifier that the server assigns, such as `github_login` or `capital_of_france`, and each value is a request object. In the schema's example, every request object has a `method` and `params`:

```json
{
  "capital_of_france": {
    "method": "sampling/createMessage",
    "params": {
      "messages": [
        {"role": "user", "content": {"type": "text", "text": "What is the capital of France?"}}
      ],
      "maxTokens": 100
    }
  }
}
```